`"all"`, `"none"`, `"only"` and `"except"` are the filter variants used inside `url_sources`, the web fetch tool setting in the Claude Messages API that determines where fetchable URLs come from. Under `"all"` a source contributes in full, and under `"none"` it contributes nothing. With `"only"`, just the named tools' results contribute; with `"except"`, every result contributes apart from the named tools'. Those last two carry a `tools` array of references, each holding `type: "tool_reference"` and a `name` string. The tool name below is an example.

```json
{
  "type": "only",
  "tools": [{"type": "tool_reference", "name": "lookup_docs"}]
}
```